A conference attendee who saw an autonomous coding demo at AWS re:Invent 2025 wants to know how the demo's app was supposed to be checked from start to finish. The answer is in the GitHub repository anthropics/riv2025-long-horizon-coding-agent-demo, which is archived and no longer maintained. Its file `prompts/canopy/BUILD_PLAN.md` specifies Canopy, a JIRA-like project management application with issues, sprints, Kanban boards and epics.

The plan's `final_integration_test` element defines 12 numbered end-to-end scenarios. Each one has a description and a list of steps that mix user actions with "Verify" checks, using made-up sample data such as a project named "My First Project" with the key "MFP". A typical pair of steps reads:

```
10. Save issue
11. Verify issue appears in "To Do" column as MFP-1
```